# Troubleshooting a credential helper in Claude Desktop on 3P

The credential helper is the executable named by `inferenceCredentialHelper` that prints an inference token for Claude Desktop on 3P. Its arguments come from the `inferenceCredentialHelperArgs` array.

**The app says the configuration can't be used, and the helper never starts.** Inspect every entry in `inferenceCredentialHelperArgs`. An empty entry is rejected, as is one that contains a double quote (`"`), a percent sign (`%`) or a control character. A single bad entry stops Claude Desktop from running the helper until it is fixed.

**The arguments were deployed through a macOS configuration profile or the Windows registry.** Confirm the encoding. In those two places the array has to be written as a JSON string, the same treatment that other array-typed keys get.

**A Windows batch helper sees quotes around its values.** This is expected for `.cmd` and `.bat` files, which receive each argument wrapped in double quotes. Read the values with the tilde form:

```bat
@echo off
set "FLAG=%~1"
set "ENVIRONMENT=%~2"
```

No unwrapping is needed for `.ps1` or `.exe` helpers, or on macOS and Linux, where values arrive as written.

**The helper can't write or find its files when the app runs it.** Look for relative paths. They resolve against the helper's working directory, and that may be `/` on macOS and Linux or `System32` on Windows, where users can't write. Give the full path of each file that is read or written.

**You suspect that launching from the Dock or Finder hides `aws` or `gcloud`.** The helper's `PATH` includes the user's login-shell `PATH` and standard install locations on top of the app's launch environment, so tools like these can be called by name however the app was opened.